**The error says a resumption token is required, but my original request never used Resumable Messages. I only have a fallback credit token. Where do I get the other one?**

You don't need one. A fallback credit token comes from a request that was made without Resumable Messages, the Claude API beta that resumes turns with a resumption token. The retry carrying that credit token has to be made the same way, so remove `resumption` from it and send it again.

The 400 `invalid_request_error` with `resumption_token_required` in `error.details.error_code` is how the API flags a request that has a fallback credit token and no resumption token. The code's name is shared with other causes, where sending the token is the fix, but here the fix is omitting `resumption`.